# Briefing: Before Writing Zoom Command Channel Code for Linux

**Subject.** The command channel of the Zoom Video SDK passes custom messages, called commands, between participants. These notes draw on the Linux example in the Zoom plugin, a partner-built Claude plugin in Anthropic's knowledge-work-plugins repository.

**Reference code.** The example names videosdk-linux-raw-recording-sample as the official sample, at https://github.com/zoom/videosdk-linux-raw-recording-sample.

**Headers.** The plugin's code includes `zoom_video_sdk_api.h` and `zoom_video_sdk_interface.h` for the SDK and `glib.h` for GLib. After the includes it uses the `USING_ZOOM_VIDEO_SDK_NAMESPACE` macro.

**Strings.** Developers coming from Windows need to change string types. Windows command strings are wide, typed `const wchar_t*`. Linux command strings are UTF-8, typed `const char*`, as in this handler signature from the example:

```cpp
void OnCommandReceived(IZoomVideoSDKUser* sender, const char* command);
```

**Reach.** The example flags one point as important: the command channel is session-scoped. It "does NOT span across different sessions," so a participant in one session cannot use it to message a participant in another.

**Capacity and delivery.** The plugin's table of limitations caps the message rate at 60 messages per second and recommends keeping each message to about 1KB at most. The size figure is a recommendation. Reliability is listed as best effort, which means that delivery is not guaranteed, and the table gives the scope as the same session only.